**Twenty IDs, twenty round trips**

*Q:* `get_order` tool takes one ID. Heavy tasks on my Claude API agent crawl. Fix?

*A:* Let the tool return more each time it is called. A version that accepts several IDs at once, or a listing tool that serves bigger pages, lets a heavy task finish in fewer model calls. That matters because every call pays its own time to first token, and the number of calls is often the dominant term in a multi-turn agent's latency. The cost shows up on the input side: larger results mean more input tokens and a context that grows faster. Pick the batch or page size by weighing the calls saved against that growth, and run your eval on the change.